**Odd one: `prefix_diff.py --scan` printed nothing, but Claude Mythos 5.1 still loses reasoning mid-conversation. Is the scanner broken?**

Probably not, because silence from the scan was never proof of compliance. It matches regex patterns, and an application can always express an edit in a form those patterns don't know. Under preserved thinking, the Claude API invalidates `thinking` blocks after any such edit to earlier content, however your code spells it.

The instrument for detecting edits is the pair diff, which compares consecutive requests from a captured conversation:

```text
python3 shared/preserved-thinking-migration/prefix_diff.py captures/conversation-0001.jsonl
```

It reports `MATCH` or `MISMATCH` for each pair and names the site that changed. Check the line that counts replayed thinking blocks too, since a pair with zero of them proves nothing about preserved thinking. Read the code by hand as well.